**Q: What does the TypeScript for an MCPB server look like?**

A: It looks like an ordinary stdio MCP server. The example in the build-mcpb skill (Anthropic's mcp-server-dev plugin) creates an `McpServer`, registers tools with `server.registerTool(name, { description, inputSchema, annotations }, handler)`, and connects over `StdioServerTransport`. Input schemas use zod, and read-only tools carry `readOnlyHint: true`.

```typescript
import { McpServer } from "@modelcontextprotocol/sdk/server/mcp.js";
import { StdioServerTransport } from "@modelcontextprotocol/sdk/server/stdio.js";
import { z } from "zod";
import { readFile } from "node:fs/promises";
import { join } from "node:path";
import { homedir } from "node:os";

const ROOT = (process.env.ROOT_DIR ?? join(homedir(), "Documents"));

const server = new McpServer({ name: "local-files", version: "0.1.0" });

server.registerTool(
  "read_file",
  {
    description: "Read a file's contents. Path is relative to the configured root.",
    inputSchema: { path: z.string() },
    annotations: { readOnlyHint: true },
  },
  async ({ path }) => {
    const text = await readFile(join(ROOT, path), "utf8");
    return { content: [{ type: "text", text }] };
  },
);

const transport = new StdioServerTransport();
await server.connect(transport);
```

The skill warns that MCPB has no sandbox, so validating paths and refusing to escape `ROOT` is your job.